A platform engineer installs plugins from a script and needs to know whether any configuration is still missing afterward. Her colleague builds a mod with its own pane and wants it to know when something is sitting over the input area.

Claude Code 2.1.323 added a field for each of them. The result of `claude plugin install --json` now includes `unsetOptionCount`, which gives how many of the plugin's `userConfig` options are not yet set. Her script can read that number after the install.

For the colleague, the props that a mod's pane is drawn with now include `isPromptCovered`. This prop tells the pane when a dialog, or a field above the prompt, covers the prompt.